`--transform` takes a GJSON path (a field-selection expression for JSON), and on list endpoints the Anthropic CLI (`ant`) evaluates it once for every item. In the example, each agent yields its own object holding `id`, `name` and `model`:

```sh
ant beta:agents list --transform '{id,name,model}' --format jsonl
```

The exception is `--format raw`. With that format, the path is applied to the whole page and no longer to the individual items.